**What causes a plugin's skill to activate**

Activation of a skill in a Claude Code plugin is autonomous: it happens when the context of the current task matches what the skill says about its own use. Anthropic's `plugin-structure` skill, which states this behavior, is itself an example, since it lists trigger phrases such as "create a plugin" and "set up plugin.json". The text that Claude Code matches against the task context is the `description` in the YAML frontmatter of the skill's `SKILL.md` file.